**Lab exercise: granting access one step at a time on Claude Platform on AWS**

In this lab you begin with an AWS IAM role that has no Claude Managed Agents permissions and add `aws-external-anthropic` actions as each step requires them.

**Step 1: workspace.** Create one without writing API code. The AWS Console can create, update or archive workspaces, and so can the Claude Console for a user with the Admin role. Should you want an encryption key, the Claude Console can register and attach it.

**Step 2: environment.** Add `CreateEnvironment` and call `POST /v1/environments`. Add `ListEnvironments` to see the result at `GET /v1/environments`, then `UpdateEnvironment` to change it through `POST /v1/environments/{id}`. Hold back `ArchiveEnvironment` (`POST /v1/environments/{id}/archive`) and `DeleteEnvironment` (`DELETE /v1/environments/{id}`) until you tidy up.

**Step 3: vault.** Grant `CreateVault` for `POST /v1/vaults` and `ListVaults` for `GET /v1/vaults`. Now try `GET /v1/vaults/{id}/credentials`. It is denied until you add `GetVault`, which also unlocks `GET /v1/vaults/{id}` and `GET /v1/vaults/{id}/credentials/{id}`.

**Step 4: watch a session.** Using a session that already exists, grant `GetSession` and open `GET /v1/sessions/{id}/events/stream`. Next open a thread's stream at `GET /v1/sessions/{id}/threads/{id}/stream`; the same grant suffices. It also serves plain reads of the session's events, resources, threads and thread events.

**Check your understanding.** Which steps produce which AWS CloudTrail event type? Step 3 yields Management events, as every vault and vault credential call does. Steps 2 and 4 yield Data events, the type also used for all environment work routes.